**Q: I'm new to all this and about to try `act` on my clone of Claude Code Action. Is there anything that has to be up and running on my machine first, and how would I tell?**

Docker has to be running before you use `act`. The contributing guide for anthropics/claude-code-action raises this under its common issues and gives one command for checking:

```bash
docker ps
```

Both tools are among the project's prerequisites. Docker is listed for running GitHub Actions locally, and act, the nektos/act project on GitHub, is installed automatically by the repository's test script. Having Docker installed is not the whole requirement, since the guide's instruction is to make sure it is running.